**Q: New admin here. We're setting up Claude Code for a team, and I'd rather not hand our provider API key to every developer. Is there a way around that?**

Route Claude Code through an LLM gateway, a service your organization runs between Claude Code and the model provider. With a gateway, the provider key stays server-side: you give it to the gateway so that it can authenticate the requests it forwards. Developers never need that key, because they hold gateway credentials instead.

When you roll it out, issue each developer their own gateway credential. Usage is then attributed to that developer, and offboarding someone means revoking one credential. This arrangement works whether the gateway's upstream is Anthropic's API or a cloud provider.